**My MCP client gives me a list of tools from a local server. How do I make them something Claude can call? We use several languages.**

The Anthropic SDK has a client-side helper that converts Model Context Protocol (MCP) tools to Claude API tools for the SDK's tool runner, which executes tools automatically. In Python, call `async_mcp_tool(tool, mcp_client)` per tool and pass the list to `client.beta.messages.tool_runner()`:

```python
tools_result = await mcp_client.list_tools()
tools = [async_mcp_tool(tool, mcp_client) for tool in tools_result.tools]
```

Here `mcp_client` is an initialized MCP `ClientSession`. The equivalents are `mcpTools(tools, mcpClient)` in TypeScript, `BetaMcp.ListToolsAsync(mcpClient)` in C#, `mcp.NewBetaTools(tools, session)` in Go, `BetaMcp.mcpTools(tools, mcpClient)` in Java, `BetaMcp::tools($tools, $mcp)` in PHP, and `Anthropic::Mcp.tools(tools, mcp_client)` in Ruby.